# How to get a high-priority alert for urgent mail

This recipe adds a listener to the email-agent demo from Anthropic's claude-agent-sdk-demos repository. Listeners are TypeScript scripts that run when an email event occurs, and this one notifies you when a new message looks urgent.

**1. Create the file.** Put a new TypeScript file in `agent/custom_scripts/listeners/`, the folder that holds one file per listener, with names like `boss-urgent-watcher.ts`. The shared types come from `agent/custom_scripts/types.ts`, reached as `"../types"`.

**2. Fill in the configuration.** `ListenerConfig` requires a unique `id`, a human-readable `name`, a boolean `enabled` that says whether the listener is active, and an `event`. You may add a `description`, but it is optional. Choose `email_received`, which fires when a new email arrives.

**3. Write the handler.** For `email_received`, the handler is given the `Email` object and the `ListenerContext`. Lowercase the subject, leave early unless it contains "urgent" or "asap", and otherwise notify.

```typescript
import type { ListenerConfig, Email, ListenerContext } from "../types";

export const config: ListenerConfig = {
  id: "urgent_watcher",
  name: "Urgent Email Watcher",
  enabled: true,
  event: "email_received"
};

export async function handler(email: Email, context: ListenerContext): Promise<void> {
  const subject = email.subject.toLowerCase();
  if (!subject.includes("urgent") && !subject.includes("asap")) return;

  await context.notify(`Urgent email: ${email.subject}`, { priority: "high" });
}
```

**4. Pick the priority.** `context.notify(message, options?)` shows a notification to the user. Its second argument, of type `NotifyOptions`, can be left out. When you include it, `priority` accepts `"low"`, `"normal"` or `"high"`, and `"high"` suits an urgent alert.